The `wrap-up` skill in anthropics/launch-your-agent ends with a step called "Last words", a single short line to the founder. The line says three things: everything lives in their Console (platform.claude.com → Managed Agents, in the key's workspace), the folder recreates the Claude Managed Agent anywhere by way of `LAUNCH.md`, and they can rerun `/wrap-up` whenever they want a fresh picture.